**A Claude Code watch without push access on GitHub**

A watch is Claude's ongoing work on a pull request in Claude Code, begun after `/ship`'s review or with `/steward`. On GitHub, a watch can't start when two conditions hold together: you can't push to the repository that the pull request goes to, and another person has commented or reviewed. `/ship` can still review your change in that situation. If the situation arises while a watch is already running, the watch ends.